# Allow rules for a named host in a Claude Tag Bundle

An allow Bundle Domain, created with the beta Claude API's Create Bundle Domain endpoint, is a network rule that lets requests through in the sessions that can use a Claude Tag Bundle. When it names a host, it covers only `GET`, `HEAD` and `OPTIONS` by default. It also stops other methods that only the environment allowed, so adding the rule can take access away as well as grant it.

```json
{
  "action": {"type": "allow"},
  "match": {"hosts": ["example.com"]}
}
```

With this body, the covered methods for `example.com` are `GET`, `HEAD` and `OPTIONS`.